A user can answer a Claude for M365 permission prompt with a pointer (mouse, finger, or pen), with a key pressed on one of its buttons, or with a key pressed somewhere else in the add-in's pane. Anthropic is told which of these happened, and whether Enter was pressed during the open prompt while no pane control held keyboard focus. Both are fixed values that never include the prompt's text. Usage events and the other metrics omit them; they are found only on the metric that counts answered prompts.